**Q: Suppose we suspect the signing key for workload authorization grants was exposed, and we stop using it on our self-hosted Claude Managed Agents server. Is the risk over at that point?**

No. A leaked key goes on working until every authorization server drops it, so the exposure lasts as long as any one of them still accepts the key.

The reach of the key is broad, too. With workload authorization grants (beta), the server signs a short-lived JWT that identifies an agent and trades it at an authorization server for an access token. Whoever holds the signing key can sign as any agent, not only one. Get each authorization server to drop the key before you treat the leak as closed.